`client.beta.messages.thread(...)` in the Python SDK returns the thread helper for Claude API message threads (beta), which applies the field rules on its own. It omits `system` and `tools` from continue requests and resends the fixed fields, such as `model` and the top-level `cache_control`, on every turn.

```python
client = anthropic.Anthropic()

thread = client.beta.messages.thread(
    model="claude-opus-5-6",
    max_tokens=1024,
    cache_control={"type": "ephemeral"},
    system="You answer questions about bicycle repair.",
)
thread.send({"role": "user", "content": "My chain skips."})
thread.send({"role": "user", "content": "Which tool do I need?"})
```

The second `send` goes out without `system` but with the same `model` and `cache_control`.